Human feedback is not continuous on a lengthy autonomous job, yet Claude still needs to establish that what it produced is correct. Developers building agents for tasks that span multiple context windows should therefore provide verification tools. Where the output is a user interface, tools that let Claude check the UI are helpful: the browser use tool, the computer use tool, or an MCP server for browser automation.